**Same model, same tool, accepted on one cloud and refused on another**

A Claude Sonnet 5.5 or Claude Opus 5.5 computer use request can pass on Amazon Bedrock and fail on Google Cloud or the Claude API, where only `computer_toolset_20260801` is accepted for those models. Claude Mythos 5.2 and Claude Fable 5.2 show a wider split, passing on Bedrock and failing on all other platforms. The tool behind both patterns is `computer_20251124`. Bedrock gives no such allowance to `computer_20250124`, which Mythos 5.2, Fable 5.2 and Sonnet 5.5 refuse wherever they run.